**What to check before an agent answers messages mid-call**

A developer who wants a Claude Managed Agents (beta) agent to reply to users while a tool call is open should check the setup first. The SDK or CLI has to be on its latest version, and an agent environment has to exist. The configured agent needs a model that supports the feature. So does each predefined agent it lists for subagents or workflows; checking only the main agent's model isn't enough. These items together are the requirements for async tools.